The "Risk Paradox" in the scientific-problem-selection skill, from Anthropic's Bio-Research plugin, advises scientists: "Don't avoid risk—befriend it". Its reasoning is that no risk means incremental work. The advice has a limit, because a project that needs multiple miracles should be avoided or refined. The balance that the skill recommends is risk that is understood, quantified and manageable.